**What happens to a long paste or hidden characters in VS Code**

Pasting a long log into a prompt mixes copied material with your own words. Since September 22, 2026, such a paste is marked once it exceeds either 800 characters or 2 line breaks, which lets Claude distinguish it from typed text. Invisible Unicode formatting and tag characters are stripped as well: a notice appears when they come out of a paste, and other text is cleaned ahead of sending. Both behaviors were introduced by Claude Code 2.1.280 in the chat box of the VS Code extension.